Priya's cleanup script removes one Claude add-on without trouble, then gets an HTTP 400 on the next. She is a DevOps engineer in a Claude Enterprise organization, and the add-on that failed is one her team keeps in a repository and syncs from there.

The response is expected behavior of the Plugins API's Delete Plugin endpoint, `DELETE /v1/organizations/plugins/{plugin_id}`. Only a Plugin in a `manual` marketplace can be deleted with this call. A Plugin that is synchronized from a repository cannot, and the attempt returns 400. The way to remove a synchronized Plugin is to remove it from the repository. Priya should split her cleanup into two paths: Plugins in a `manual` marketplace go through the endpoint, where deletion is permanent and includes all versions, and synchronized Plugins are taken out of the repository they come from.